**Q: I've used tools with Claude for a while, and one of my flows includes the wait tool. Tools work in the Message Batches API, so can I submit that flow as a batch request unchanged?**

No. Tools in general work in the Message Batches API, but async tools are excluded. A batch request can't use the wait tool, and it can't set `status` on a `tool_result`.

The naming can mislead: the batch itself is processed asynchronously, yet that doesn't extend to async tools inside its requests. Before batching, take the wait tool out of the request and check every `tool_result` for a `status` field. Ordinary tools can stay, and in the Java SDK you add them with `.addTool()` on the `BatchCreateParams.Request.Params` builder.